`zoom` is a member of `computer_toolset_20260801`, Claude's computer use toolset, and it can be disabled with `configs`. Doing so removes about 410 input tokens from the toolset's definition overhead, which is about 4,500 tokens with the default members. Two tools let you check the effect. The token counting endpoint estimates the count before the request is sent, and the `usage` object in the response reports the exact count for that request.